**A Claude feature works on one of the Google Cloud offerings. Safe to assume the other one has it too?**

Check before relying on it, because feature support is documented separately for each offering. Claude Models on Google Cloud (Anthropic managed) has a feature support section on its documentation page, and Claude Models on Google Cloud (Google managed) has its own. For a single feature, there is a quicker route: find the feature's page through the Features overview in the Claude Platform documentation and read its **Availability** section. That section names each offering that supports the feature, so look for the exact offering you plan to call.